The correlation table in the fictional card-declines reference in anthropics/oncall-kit covers two causes outside the shop. If one processor's declines have spiked and its status feed shows degradation, that usually means an upstream outage, and the response is to propose failover per the runbook and route to @payments-core. If declines are up for only one card network and issuer-decline codes dominate, that usually means an issuer-side event, which calls for comms to support and no code action.